Scrolling back through a long fullscreen transcript in Ghostty, Felix notices that the wheel no longer speeds up the way it did last week. He liked the faster movement and wants it back.

Claude Code 2.1.352 turned fullscreen scroll acceleration off by default in three terminals: Terminal.app, Ghostty and Rex. Since Felix uses Ghostty, updating to that version switched acceleration off for him.

The feature was not removed, only its default changed. To turn it back on, he sets `wheelScrollAccelerationEnabled` to `true`. The same setting works for a colleague on Terminal.app or Rex who prefers the old behavior. Anyone on those three terminals who is content with scrolling that doesn't accelerate needs to do nothing, because off is now the default there.